A logistics company reaches Claude Fable 5.2 through a provider that has no server-side support for refusal fallbacks, the feature that retries a refused request on another model. Its Ruby developer still wants declined requests in the dispatch assistant to get a second attempt, and is about to write the retry loop herself.

On such providers the Anthropic Ruby SDK performs the retry. Leave the server-side `fallbacks` parameter out of the request. Create the client with a `middleware:` array holding `Anthropic::BetaRefusalFallbackMiddleware`, and give it the fallback model as that provider's own model ID.

```ruby
client = Anthropic::Client.new(
  middleware: [
    Anthropic::BetaRefusalFallbackMiddleware.new([{model: provider_model_id}])
  ]
)
```

`provider_model_id` stands for the ID the provider uses. The middleware works with beta calls: each `client.beta.messages` call also passes `request_options: {fallback_state: state}`, where `state` is one `Anthropic::BetaFallbackState.new` per conversation.